Someone reading an estimated tax document can learn from its subline when it was prepared and which year its rate tables came from, and the same subline says "For review by your accountant." Above that is a second-level (H2) heading that reads "Estimated tax summary" and states both the quarter and the tax year. This is the header format for the quarterly summary produced by tax-season-organizer, a skill in the Small Business plugin by Anthropic.